Setting `web_tools.max_content_tokens` puts a ceiling on the number of tokens the model reads from each fetched page. It applies to every agent on a self-hosted Claude Managed Agents server. Adding the setting turns on the web tools (`web_search` and `web_fetch`) as well, and you need to apply the change after adding it.